Internal use is the limit of zero data retention (ZDR) for an end customer, which is a platform's customer that applied to Anthropic and was approved. If that end customer also serves Claude to its own customers, those other requests don't get ZDR. The platform on the Claude API keeps them in its workspace with 30-day retention and sends only the end customer's internal-use requests through the workspace with ZDR.